**Does Anthropic have anything ready-made for answering staff questions about the company handbook?**

Yes. The human-resources plugin in Anthropic's GitHub repository anthropics/knowledge-work-plugins includes a skill called policy-lookup. Its job is to find company policies and explain them in plain language, so an employee can ask about policies, benefits or procedures and get an answer they can follow. The skill gets its material in one of two ways: it searches knowledge bases that have been connected to it, or it works from handbook content that the user supplies. The plugin is designed primarily for Cowork, Anthropic's agentic desktop application, and it also works in Claude Code.